Appending `-5` to every family name yields a listed Claude model ID in four cases out of five. It fails for Haiku, where the current models include no plain version 5 and the 5-series option is `claude-haiku-5-5`; constructed IDs that are incorrect cause API errors. The four plain version 5 models that do exist are Active with a 1M context window and 128K max output: `claude-opus-5`, `claude-sonnet-5`, `claude-fable-5` and, for verified organizations only, `claude-mythos-5`.